`passthrough` marks the user profile of a company that buys API access from a Claude Platform vendor, and it carries a limit. The end-customer application path, in which a vendor's customers apply to Anthropic for zero data retention (ZDR) on Covered Models from an enrollment link, isn't available to such a company as a way of getting ZDR.